**If I ask Claude to look at my ActVox workspace through the plugin, it'll start editing things on its own, won't it?**

No, the actvox skill is not described that way. This skill, one of four in the ActVox plugin for Claude, is for when a user wants Claude to read or update an ActVox workspace, meaning its pages, databases, comments, files or assigned tasks. Its description in the Claude marketplace says that it inspects first and writes only when the user asks. A request to look at a page is therefore a matter of inspection, while a change needs your request. The skill reaches the workspace by using the actvox MCP server.